**Q: Hi! I'm pretty new to Claude Code in VS Code, and I heard there's a different design for the panel that I can try. Where do I turn it on, and why did nothing happen when I flipped it?**

The setting is called `claudeCode.newLook`. Claude Code 2.1.333 added it to the VS Code extension as a way to try a new look for the panel.

Seeing no immediate change is expected, because the setting applies after a reload. Change `claudeCode.newLook` in your VS Code settings, then reload, and the panel picks up the choice at that point. You need version 2.1.333 or later, since that is the release that introduced the setting.